Last month someone changed the prompt of an insurance-quote agent, and there is no diff, no reviewer and no record of the old wording. The team wants agent definitions in Git next to the application code.

The `ant` CLI does this for Claude Managed Agents (beta). Agents, environments and skills are kept as version-controlled files, for example under `agents/<agent-name>/`, and one command syncs them:

```
ant apply
```

The agent's ID is recorded in `claude-lock.json`, so each run can load it and create a session. From then on, change the agent by editing its file and re-running the command, because an update made outside the files makes the next `ant apply` refuse to run.

The same CLI drives the API from the shell, where it offers `--transform` and `@file` inlining.